A sales coordinator converts each quarterly workbook and PowerPoint deck to plain text before attaching it to a Chat conversation in Claude Desktop on third-party (3P). The conversion is slow, and she still totals the numbers herself.

Advanced file analysis addresses this. Without it, Chat can read attached files only in the formats that Claude understands natively. With it, Claude can also run code against attachments and, for a conversation inside a project, against files in the project's folders. It is useful for spreadsheets, PowerPoint files, and other formats that need parsing, and for inline data analysis on attached data.

Once the feature is on, she attaches the original files and asks for the totals. The code runs in an isolated local virtual machine, where attachments and project folders are read-only.